`sudo chown $(whoami) ~/.zshrc` and `chmod u+w ~/.zshrc` are the two repairs for a shell configuration file that gives a permission error during Claude Code PATH setup. The `chown` command takes ownership when another user, such as `root`, owns the file, and it requires administrator rights. The `chmod` command makes the file writable when you already own it and it is read-only.

```bash
# Owned by another user, such as root
sudo chown $(whoami) ~/.zshrc

# Owned by you, but read-only
chmod u+w ~/.zshrc
```

Use the file named in your error. Afterward, rerun the two PATH commands for your shell that add `~/.local/bin`.